Sometimes a conversation with an agent should branch from a particular point, for example to pursue a different approach from there. In the Claude Agent SDK for TypeScript, branching a conversation this way became possible in version 0.2.76. The caller supplies the session's ID and, optionally, an options argument to the function named `forkSession`:

```ts
forkSession(sessionId, opts?)
```